**41.5 seconds saved by limiting the reply**

A claim decision that needed 46.4 seconds arrived in 4.9 once the system prompt limited the reply to a decision and a one-sentence reason. Output fell from 4,913 tokens to 433, and the thinking share of that output fell from 2,083 tokens to 296, so requesting less text also meant less reasoning. These figures were reported in November 2026 by the Claude Cookbook "Latency Optimization on the Claude API", comparing a free-form write-up with a two-line format under its lever of prompting for shorter answers. Timings shift with service conditions.